**Scattered chats and a handwritten mistake log**

Nadia, a nonprofit program manager, has practiced a dozen consulting cases with Claude in unrelated conversations. She tracks her errors in a notebook and can't tell whether she is improving.

A Project in Claude fits this need as a single place to keep all her case work. She creates one named "Case Practice" and does every case there, which lets her compare across cases and see her progress over time.

With Memory in Projects, Claude can remember and track her level of understanding and give more targeted feedback. One example is identifying the concepts or frameworks she often struggles with, which is the job her notebook was doing. Nadia uploads each new case in the Project and shares her recommendations there for review.